Choosing a different model for delegated work in Claude Code can change how much the worker can hold in context. A parent conversation with a larger window doesn't pass that capacity down to a non-fork subagent running on a model with a smaller one; the subagent is limited to what its model offers. The subagent's own model is what determines its context window size.